**Every night we submit batches that generate very long reports on Claude Opus 4.6. Do I need to touch the output size before switching to Claude Opus 5.6?**

Check it, and lower it if any request asks for more than 128,000 output tokens. When you migrate to Claude Opus 5.6 (`claude-opus-5-6`), each batch request should be limited to 128,000 output tokens. The number applies per request.

This step covers your starting model, Claude Opus 4.6, along with Claude Opus 5.5, 5, 4.8, 4.7, Claude Sonnet 5.5, and Claude Sonnet 5. Keep in mind that thinking on Claude Opus 5.6 counts toward `max_tokens`, so a long report shares that limit with the model's thinking.